**Claude thinking support, sorted by model family**

Teams often ask about a family ("does Sonnet think?") when support is really listed per model ID. The table regroups the models that support thinking, the feature in which Claude reasons through a problem before answering.

| Family | 4.x models | 5.x models |
|---|---|---|
| Opus | `claude-opus-4-5-20251101`, `claude-opus-4-6`, `claude-opus-4-7`, `claude-opus-4-8` | `claude-opus-5`, `claude-opus-5-5`, `claude-opus-5-6` |
| Sonnet | `claude-sonnet-4-6` | `claude-sonnet-5`, `claude-sonnet-5-5`, `claude-sonnet-5-6` |
| Haiku | `claude-haiku-4-5-20251001` | `claude-haiku-5-5` |
| Fable | none | `claude-fable-5`, `claude-fable-5-1`, `claude-fable-5-2` |
| Mythos | none | `claude-mythos-5`, `claude-mythos-5-1`, `claude-mythos-5-2` |

One more supported model carries no version number: `claude-mythos-preview`. Counting it, twenty models support thinking, of which six are 4.x and thirteen are 5.x. Two IDs end in a date, `claude-opus-4-5-20251101` and `claude-haiku-4-5-20251001`, and should be copied in full.

**Where the feature runs.** Seven platforms offer thinking, each with stable status:

- From Anthropic directly: the Claude API.
- On AWS: Amazon Bedrock, Amazon Bedrock (bedrock-runtime), and Claude Platform on AWS.
- On Google Cloud: Claude Models on Google Cloud (Anthropic managed) and Claude Models on Google Cloud (Google managed).
- On Microsoft: Microsoft Foundry.

The table and the list answer two different questions, one about models and one about platforms. They don't say which model is offered on which platform.

**Status and data retention.** The feature as a whole is stable. It is eligible for ZDR (zero data retention), but that eligibility has an exception that should always be quoted with it: restrictions apply to Covered Models.